A graduate student named Tomás has never worked with a vector database. His advisor wants a small Python prototype by next week, and Tomás would like a project set up for him along with a guided first lesson.

In the Pinecone plugin for Claude Code, one slash command, a command typed with a leading slash inside Claude Code, covers this start:

```
/pinecone:quickstart
```

According to the plugin's listing, the command generates AGENTS.md files, initializes Python projects, and walks the user through a Python tutorial. Tomás gets the starting project and the lesson from that single command, and both are in the language his prototype needs. The plugin requires a Pinecone API key set as the PINECONE_API_KEY environment variable before Claude Code is started, so he sets that first and then runs the command.